A customer of Elin's workflow builder enters the name of a tool from an MCP server in a hook matcher field, and the form refuses to save it. Elin's validator rejects every name it cannot find in a list.

With the TypeScript Agent SDK, either of two tests confirms a tool name: `BUILTIN_TOOL_NAMES`, the list of Claude Code's built-in tool names, includes it, or `Object.hasOwn(LEGACY_TOOL_NAME_ALIASES, name)` returns `true`, meaning it is an earlier name that is still accepted. A name that fails both can still be valid, because `BUILTIN_TOOL_NAMES` leaves out MCP tools and some built-in tools. Elin changes the rejection to an "unconfirmed" notice. Both constants are alpha and require Agent SDK v0.3.301 or later.

```typescript
import {
  BUILTIN_TOOL_NAMES,
  LEGACY_TOOL_NAME_ALIASES,
} from "@anthropic-ai/claude-agent-sdk";

function isConfirmed(name: string): boolean {
  return (
    (BUILTIN_TOOL_NAMES as readonly string[]).includes(name) ||
    Object.hasOwn(LEGACY_TOOL_NAME_ALIASES, name)
  );
}
```